Three passages from one page, each citable on its own, call for a payload with one source, one title and a list of text objects. In the Claude Messages API, a store policy page could be sent this way:

```json
{
  "type": "search_result",
  "source": "https://docs.company.com/store-policy",
  "title": "Store Policy",
  "content": [
    {"type": "text", "text": "Shipping: Orders leave the warehouse on weekdays."},
    {"type": "text", "text": "Returns: Unused items can be sent back."},
    {"type": "text", "text": "Support: Questions go through the help desk."}
  ],
  "citations": {"enabled": true}
}
```

The passages occupy indices 0, 1 and 2, and the final field turns citations on, since they are off by default. This shape is the multi-block form of the `search_result` content block.